Open Targets is a connector listed in the Claude marketplace, where it carries the description "Drug target discovery and prioritisation platform." The connector is an MCP (Model Context Protocol) integration. Its listing says that it provides a purpose-built interface, together with instructions, for accessing and interpreting the data and analyses held in the Open Targets Platform. The marketplace page offers an "Add to Claude" link for it.